**Self-test: true or false on Claude Models on Google Cloud (Anthropic managed)**

The offering is the Claude API, run by Anthropic and reached through a Google Cloud project. Judge each statement before reading its answer.

**1. The offering is limited to the Messages API.**
False. It also provides the Models API, Claude Managed Agents, and administration and compliance features: workspaces, user profiles, reporting and compliance APIs, encryption keys and data handling options. Claude Code can be used with the Google Cloud project too.

**2. Prompt caching defaults to the 1-hour duration.**
False. The default is the 5-minute duration. The 1-hour duration is also supported, together with automatic caching, explicit cache breakpoints and cache diagnostics.

**3. Batch processing, token counting and fast mode are available.**
True. All three are supported, and none is labeled beta.

**4. The computer use tool is beta.**
False. The computer use, browser use and memory tools carry no beta label. The label belongs to the browser and computer use SDK toolsets, the memory tool helpers and the advisor tool.

**5. Session budgets and vaults in Claude Managed Agents are beta.**
True. The same goes for agent configurations, permission policies, GitHub access, memory stores, outcomes, event deltas, async tools in Claude Managed Agents, scheduled deployments and multiagent orchestration, including its dynamic workflows and session threads.

**6. Messages API features never carry over to Claude Managed Agents.**
False. Some do, such as the Files API and the MCP connector. The **Availability** section of each feature's page gives the details.